**Tax or VAT ID changes after Claude signup: what they affect**

A Tax or VAT ID on a paid Claude account is not fixed at signup. The account holder can add one later or update the existing one. The change has a limit in time, however: updated billing details take effect only for future billing cycles. Invoices that were completed earlier stay as they are, because they cannot be updated retroactively.